A language-tutoring app files each chat under a fixed list of labels. Now and then a chat lands in no folder, although the API call succeeded. The developer uses Claude Haiku 5.5 with this schema:

```json
{
  "type": "string",
  "enum": ["Conversation Topic 1", "Conversation Topic 2", "Conversation topic 3"]
}
```

The unfiled chats carry `"Conversation Topic 3"`, with a capital "T" that the third entry lacks.

Structured outputs on Claude Platform constrain output to a JSON schema, but on Claude Mythos Preview and models numbered 5.5 or lower they don't guarantee the capitalization of string `enum` and `const` values. The mismatch typically falls on the first letter of a word following a space. Nothing flags it: the response completes normally, without an error or a special `stop_reason`. Both JSON outputs and strict tool use (`strict: true`) are affected. Comparing labels case-insensitively puts those chats in the right folder.